**Permitting only some HTTP methods to a host with Claude Tag**

Say requests to `example.com` should use `GET` and `HEAD` but not `DELETE`. Check first whether a credential or a different allow entry matches `DELETE` requests to that host, because such a match still lets them through. Then add this domain entry to the Bundle:

```json
{
  "match": {"hosts": ["example.com"], "methods": ["GET", "HEAD"]},
  "action": {"type": "allow"}
}
```

The tool for this job in the Claude Tag API, a beta for Claude Enterprise organizations, is an allow entry that names the host and lists the wanted `methods`.